**An upgrade that quietly moved an unset value**

A tax-free-shopping kiosk app changed its model from Claude Sonnet 5 to Claude Sonnet 5.6 and touched nothing else. The tester is now listing which assumptions in the old test plan still hold.

Two need rewriting. Both models use adaptive thinking, in which the model decides how much to think, but it is on by default on Claude Sonnet 5 and always on for Claude Sonnet 5.6. The `effort` parameter, which steers that thinking, also has a different default on the Claude API: `high` on Claude Sonnet 5 and `medium` on Claude Sonnet 5.6. Because the kiosk never set `effort`, its requests moved from `high` to `medium`; setting the parameter explicitly removes the dependence on defaults.

The size tests carry over unchanged. Both models have a 1M-token context window and a 128K-token max output.